**I figured Claude reads the conversation and assigns it to the right cost code automatically. Isn't that how the tag reports work?**

No. Projects and tags in Claude Enterprise usage and cost reports are self-reported. A person decides which claude.ai project to work in, and people decide which tags that project carries, such as a `cost_code` tag with the value `CC-4410`. The Usage and Cost Analytics API reports the usage under those choices, and Claude doesn't check whether the work really belongs to the project or the tag. A per-code total therefore reflects where people filed their work, which is worth remembering before you charge it back. Grouping by project and by project tag is in beta, for Claude Enterprise organizations with access to project tags.